"About 6,600 tokens for tools" reads the estimate that a publishing house's engineer wrote for a royalty assistant. The assistant visits distributor dashboards, edits local report files and calls an in-house function that converts currencies. Real requests come in above the estimate even before any page is returned.

That number belongs to one thing only: the browser use tool, declared as `browser_toolset_20260801` with its default members (about 6,670 input tokens on Claude Sonnet 5, about 6,610 on the other supported models). It doesn't include other tools in the same Messages API request. The text editor tool that changes the report files has a token cost of its own, and so does the custom currency tool. The same would be true of the bash tool or the computer use tool. The engineer should estimate the complete request with the token counting endpoint, then confirm against the response's `usage`.